Linking a cloud account in the Enterprise Frontier Safeguards (beta) application can bring up a question in Anthropic's Verification Portal: is this account for internal use or customer use? Products for people outside your company count as customer use. Work out the right answer for each account before you link it, because changing it later can take a support request.